`wait` is unavailable as a custom tool name in a request that declares the async tools wait tool on the Claude Messages API. The wait tool, which Claude calls until a slow result arrives, always has that name and the type `wait_20261101`. A custom tool called `wait` doesn't count as the wait tool, and `tools` can't have both, so give the custom one another name. Async tools run on Claude Opus 4.8 and newer models.

```json
{ "type": "wait_20261101", "name": "wait" }
```